The Code with Claude session on CyberAgent, given by the tech lead of MG-DX, covers the agent and workflow architecture they built. According to the session description, the purpose of that architecture was to move from "using AI" to "delegating to AI." The talk also addresses what those changes look like in the metrics.